# Worked example: an organization-wide audit hook in Claude Code

A Claude for Teams organization wants a script to run whenever Claude Code edits or writes a file, for all of its developers. It has no device management system. Server-managed settings, offered on Claude for Teams and Claude for Enterprise, suit this case: the configuration comes from Anthropic's servers, and clients fetch it automatically once users authenticate with an eligible credential on a platform that supports server-managed delivery.

**Can a hook be delivered this way?** Yes. A hook executes a shell command on an event, and server-managed settings accept hooks along with environment variables, managed-only settings such as `allowManagedPermissionRulesOnly`, and the rest of what `settings.json` offers. Only a short list of settings restricted to OS-level policy delivery is excluded.

**The configuration.** The hook format is the same as in `settings.json`:

```json
{
  "hooks": {
    "PostToolUse": [
      {
        "matcher": "Edit|Write",
        "hooks": [
          { "type": "command", "command": "/usr/local/bin/audit-edit.sh" }
        ]
      }
    ]
  }
}
```

This runs `/usr/local/bin/audit-edit.sh` after `Edit` and `Write` tool calls across the organization.

**What developers see.** Since hooks execute shell commands, users approve them first when Claude Code asks for approval.

**A later addition.** Suppose the organization then wants the auto mode classifier to know which repos, buckets, and domains it trusts. An `autoMode` block is delivered the same way as the hook. Its entries affect what the classifier blocks, so the Owner should first read the Configure auto mode documentation, which has important warnings about the `environment`, `allow`, `soft_deny`, and `hard_deny` fields.